Skipping a week of meal-kit deliveries means opening an account page, waiting for scripts to draw the calendar, and pressing a toggle. A developer building a household-subscriptions helper wants Claude to do that chore across several services.

Two traits of this job point to Claude's browser use tool. First, the task never leaves webpages and consists of acting on them. Second, the calendar is built with JavaScript. Either trait is a reason to choose browser use, and this helper has both.

The developer adds `{"type": "browser_toolset_20260801"}` to the `tools` array of a Messages API request, and the helper's own browser automation executes the calls Claude returns, such as `navigate` and `left_click`. These actions happen on live pages, so a skipped delivery is a real effect, and page content counts as untrusted input.